DeepIP's connector for Claude consists entirely of read-only retrieval tools. Its listing in the Claude marketplace is not uniform on claim charts: the opening summary says the connector lets Claude "run DeepIP claim-chart workflows for signed-in users," whereas the detailed description states, "Claim-chart analysis, context creation, and document import are not available on this connector."